# Decision guide: which Claude for Government readiness blocks are out of an owner's hands?

An organization owner in Claude for Government can resolve some readiness checks directly, while others belong to Anthropic or to the tenant administrator. The Readiness page in the organization admin portal helps you tell them apart. Its first unfinished required step gives the reason it is blocked, then shows either a button to the page holding the fix or a label such as **Waiting on Anthropic** or **Waiting on your tenant admin**.

**If there is a button,** follow it to the page where the fix is made.

**If "Activate the organization" is unfinished,** the step belongs to Anthropic. The organization has been deactivated, so members cannot sign in, and no other check can be cleared for as long as it stays inactive.

**If "Add credits" is unfinished,** the step also belongs to Anthropic, the only party that can add credits. The billing account behind your organization needs them, and in the meantime each message from a user on a self-managed seat tier is refused.

**If "Raise the organization's spend cap" is unfinished,** the step belongs to a tenant administrator, since nobody else can change caps. The cap that a tenant administrator set is too low to cover a request, and users on a self-managed tier have every request refused until it is raised or cleared.

For steps that wait on the tenant administrator, point them to the tenant Readiness page. It gathers the checklist of every organization in one place, and they can clear their steps from there.